Skills, the feature that lets users teach Claude a workflow once for consistent reuse, had drawn strong interest since launching in October, Anthropic said in its January 29, 2026 skills guide announcement. The company named four groups. Developers wanted Claude to follow specific workflows consistently. Power users were automating repeatable tasks like document creation or research processes. Teams were looking to standardize how Claude operates across their organization, and MCP connector builders were pairing their integrations with reliable workflows.